**Our service has called Claude through bedrock-runtime for a long time. I'd like to start tuning token spend per request, and maybe try Managed Agents later. What can I count on?**

Per-request tuning is covered by the effort parameter, set as `output_config.effort` in the Messages API. On Amazon Bedrock (bedrock-runtime), the Messages API is the only API listed for effort; there is no Managed Agents listing. The supported models, by family:

- Fable: Claude Fable 5.2, 5.1 and 5
- Mythos: Claude Mythos 5.2 and 5.1
- Opus: Claude Opus 5.6, 5.5, 5, 4.8, 4.7, 4.6 and 4.5
- Sonnet: Claude Sonnet 5.6, 5.5, 5 and 4.6
- Haiku: Claude Haiku 5.5

That makes seventeen models, and Claude Mythos 5 is not among them.